**Matching values to fields in a legacy cost report row**

A value of `"claude-opus-5-5"` in a Claude Enterprise cost row is a `model`, and `"chat"` is a `product`. The pricing tier `"0-200k"` belongs to `context_window`, `"code_execution"` to `cost_type`, `"global"` to `inference_geo` and `"fast"` to `speed`. Direct messages with Claude Tag (Claude in Slack) show as `"dm"` under `claude_tag_category`, while `"cache_creation.ephemeral_1h_input_tokens"` is a `token_type`. These are example values for the legacy Claude API endpoint `GET /v1/organizations/analytics/cost_report`, which needs `read:analytics` and fills a dimension only when `group_by[]` names it. Anything new should call `GET /v1/organizations/analytics/cost`.